The entry `{ memory_toolset_20261030 = {} }` lets an agent use a memory store when the agent runs on Claude Managed Agents on Amazon Bedrock and is defined with the Anthropic Terraform provider (beta, `platform = "bedrock"`). It is added to the agent's `tools`.

```hcl
{ memory_toolset_20261030 = {} }
```

Its form matches the provider's convention for tool entries: the tool type is the key, here `memory_toolset_20261030`, and the value in this entry is an empty object. Claude API request bodies can have a different shape, so they shouldn't be pasted in its place.